"Is the new version actually better?" asks a sales analyst who has revised his forecasting skill several times and no longer trusts his own eye.

For a more rigorous comparison between two versions of a skill, the skill-creator skill in Anthropic's claude-plugins-official repository offers a blind comparison system. Two outputs go to an independent agent that isn't told which is which, and that agent judges their quality. Afterward, the reason the winner won is analyzed. Claude reads two files for the details: `agents/comparator.md` and `agents/analyzer.md`.

The system comes with conditions. It is optional, and it requires subagents. Skill-creator also says that most users won't need it, because the human review loop, in which the user inspects outputs and leaves feedback, is usually sufficient. The analyst's question is the very example that skill-creator gives of when blind comparison fits.